Mei generates her Linux access rules with a script that lists thousands of individual dataset folders, one entry each. One morning the restricted command never starts, and she gets an error before anything runs.

She has likely hit a ceiling in bubblewrap, the tool that Anthropic Sandbox Runtime (srt) uses on Linux to enforce filesystem rules with bind mounts. bubblewrap parses no more than 9000 arguments, which comes to about 3000 mounts. When a configuration expands into a profile beyond that, srt fails at wrap time, the moment it builds the sandboxed command string, and throws an error.

A second case fails the same way: a command that is by itself too long to be a single argument. The wrapped string runs as one argument of `sh -c`, which Linux caps at 32 pages (128 KiB with 4 KiB pages).